Exactly 1,000 tokens of fixed overhead can appear in a Claude Opus 4.7 request with `tool_choice` set to `auto`. Of those, 675 are the tool use system prompt that the Claude API adds whenever a tool is present. The other 325 are the cost of one tool's definition on Claude 4.7 and later models and on Claude Mythos Preview, a figure that falls to 244 on Claude 4.6 and earlier models. That definition belongs to the bash tool.